To see what moved most between the previous period and this one, the Windsor.ai for E-commerce plugin for Claude compares units, average order value, revenue and orders for every connected store through the `/compare-store-periods` command. For a view over time of orders, revenue and average order value across connected stores, with best-selling products included, the plugin's command is `/store-sales`.